`ant beta:sessions connect --web` (ant CLI 1.32.0 or later) prints a URL for viewing a Claude Managed Agents session in the browser, and that URL has two limits. It can be opened once, and the opening must happen within 2 minutes of printing. Reloading the tab where it was opened works. To open the viewer anywhere else, run the command again.